**Not sending the same opener twice**

A prospect who receives an identical opening email twice will notice, and a contact history prevents it. To give later runs that history, Claude notes each message's content, timing, recipient and position in the sequence. The entries go to HubSpot if that CRM is connected and to a file if the owner has no CRM. This record-keeping is Step 7 of outreach-composer, the outreach-writing skill in Anthropic's small-business plugin.